**How to find your way around the Zoom plugin after its "Unreleased" changes**

These steps apply to the partner-built Zoom plugin in the GitHub repository anthropics/knowledge-work-plugins, a Claude plugin for planning, building and debugging Zoom integrations. They draw on the plugin's README and on the "Unreleased" entries of its changelog.

1. **Begin with the installation notes.** The changelog records that Claude-facing installation and connector documentation was added. It also says that user-facing docs now carry less maintainer-facing wording and that skill metadata was tightened. The README instructs you to install the directory as a local Claude plugin.

2. **Look for workflows under `skills/`.** The earlier command-style workflows were converted, per the changelog, into workflows based on `SKILL.md` files. To read how `/setup-zoom-oauth` is defined, open `skills/setup-zoom-oauth/SKILL.md`; that workflow chooses the auth model, scopes and redirect flow for a Zoom app. For `/build-zoom-bot`, which builds bots, recorders and real-time meeting processors, open `skills/build-zoom-bot/SKILL.md`.

3. **Check `.mcp.json` for the bundled connectors.** The changelog names this file as the place where the main Zoom MCP server configuration was bundled. It also lists the Whiteboard MCP server as removed from the bundled plugin surface.

4. **Export tokens before using the bundled MCP servers.** The README asks for bearer tokens for whichever Zoom surfaces you want Claude to use, and gives these lines:

```bash
export ZOOM_MCP_ACCESS_TOKEN="your_zoom_user_oauth_access_token"
export ZOOM_DOCS_MCP_ACCESS_TOKEN="your_zoom_docs_mcp_access_token"
export ZOOM_WHITEBOARD_MCP_ACCESS_TOKEN="your_zoom_user_oauth_access_token"
```

The third line names a Whiteboard token. It remains in the README, although the changelog says the Whiteboard MCP server was removed from the bundle.